**What happens to a background process started in a Managed Agents bash call?**

*In a Claude Managed Agents cloud environment with async tools (beta), my agent starts a dev server in the background. I expect it to keep the thread active and to die on interrupt. Right?*

Neither expectation holds. A process that a call leaves in the background doesn't hold the thread's status at `running`. It can also survive past the call's timeout, and past an interrupt.

Its lifetime isn't guaranteed, though. If a few minutes go by in which the sandbox receives no calls, the process can stop. Having one of the agent's scripts still open doesn't protect it from that.